A developer moving an invoice-processing pipeline to Claude Sonnet 5.6 wants to balance answer quality against spend, and plans to reuse the setting tuned for the previous model.

The relevant control is the effort level, which influences how much the model thinks. It is set with `output_config.effort` in the Messages API, written `outputConfig.effort` in Java and PHP and `OutputConfig.Effort` in C# and Go. Copying the old value is unreliable, because a given level on Claude Sonnet 5.6 might not produce the amount of thinking that it does on another model.

Run a sample of the pipeline's real invoices at several levels and compare quality and cost. Begin at `medium`, the default on Claude Sonnet 5.6. Where the earlier code ran without thinking, such as a quick step that sorts invoices by type, begin at `low`.